Imagine two jobs in a Claude Enterprise organization. An audit script lists plugins and downloads their files, which are `GET` requests to the Plugins API. A release job uploads versions and removes old plugins, which are `POST` and `DELETE` requests. The audit script's Enterprise Admin API key can get by with `read:plugins`, while the release job's key uses `write:plugins`. A tool that reads and writes can hold both scopes on a single key. Certain endpoints accept additional scopes as well, and two scopes besides `read:plugins` permit reading.